Any excerpt of a drift analysis meant for a client should be run through /compliance before it is shared, and the document itself is marked "For internal use". A reader also learns the scope: either the pass was analysis only at the advisor's request, with model mapping, the draft rebalance plan and the rationale memo not run, or the model mapping and rationale memo follow. All of this is in the closing footer of the drift-analysis template for the portfolio-rebalance-review skill in Claude for Financial Advisors.